**We ask every signup "how did you hear about us?" I assume those answers are fine for context but shouldn't drive our channel numbers. Is that right?**

Yes, that matches the position of the performance-report skill in Anthropic's Marketing plugin. Asking customers directly is called self-reported attribution, and the skill says it provides useful qualitative color but is unreliable as quantitative data. The answers can add texture to a marketing report and hint at how people describe finding you. They should not be tallied up and treated as a dependable measure of how much credit each channel deserves for conversions.